A folder of rendered YAML files is how a climbing-gym chain deploys to Kubernetes, each applied with `kubectl apply`. Its developer is retiring the first link between Claude and the class-booking service and notices that the removal commands end in `helm uninstall`, a tool the team doesn't run against the cluster.

With `kubectl apply`, an old Claude Enterprise MCP tunnel marked "This is a beta tunnel" is stopped without `helm uninstall` and without the `&&` before it:

```bash
kubectl -n mcp-tunnel scale deployment/mcp-tunnel --replicas=0
kubectl -n mcp-tunnel wait --for=delete pod --timeout=330s \
  -l app.kubernetes.io/instance=mcp-tunnel,app.kubernetes.io/component=gateway
```

Once the pods are gone, the developer deletes the resources in that install's manifests from the cluster. The commands use the old install's own name, `mcp-tunnel` by default. A removal command that names `mcp-tunnel-3` would act on the replacement.